# Design note: states for a monitor of default Claude Code managed settings

A Claude Enterprise organization running in `rbac_groups` mode wants a monitor for its default Claude Code managed settings. These defaults matter because they go to every member who is in none of the RBAC Groups listed in `rbac_group_order`. The monitor calls `GET /v1/organizations/claude_code/managed_settings/rbac_group_default` in the beta Claude Code Managed Settings API and sorts each result into one state.

| Result | State |
|---|---|
| 200, `settings` is a map | Defaults are set and readable |
| 200, `settings` and `updated_at` both `null` | No defaults are set |
| 200, `settings` is `null`, `updated_at` has a value | Stored document can no longer be read |
| 400, `cmek_feature_unsupported` | Document currently cannot be read or replaced |
| 400, `cmek_key_disabled` | Reported under its own code |
| Any general HTTP error | Generic failure |

**Why rows two and three are separate.** An empty `settings` value is ambiguous on its own. The `updated_at` field settles it, because it is `null` in exactly one case: no default settings are set.

**Where the codes come from.** The monitor reads `error.details.error_code` from the response body, as the two endpoint-specific errors share status 400.

**What the alert says for `cmek_feature_unsupported`.** It should not suggest writing a new document, because replacement is blocked in this state. The available remedies are contacting support or, when the settings are no longer needed, deleting the group's settings or clearing the default.